A solo founder runs an overnight agent that tidies product data for a furniture marketplace. Worried about a runaway job, he wrote a watchdog script that guesses the cost and kills the run when the guess gets too high.

A session budget in Claude Managed Agents (beta `managed-agents-2026-04-01`) replaces the watchdog. It is a hard spend cap on one session, measured at list prices, and it is declared in the body of `POST /v1/sessions`. The `budget` object has `"type": "limit"` and a `max_list_cost` whose `amount` is cents in a string. This cURL request limits the session to $25.00:

```bash
curl -X POST https://api.anthropic.com/v1/sessions \
  -H "Content-Type: application/json" \
  -H "x-api-key: $ANTHROPIC_API_KEY" \
  -H "anthropic-version: 2026-10-21" \
  -H "anthropic-beta: managed-agents-2026-04-01" \
  -d '{
    "agent": { "type": "agent", "id": "agent_abc123" },
    "environment_id": "env_abc123",
    "async_tools": { "type": "enabled" },
    "budget": {
      "type": "limit",
      "max_list_cost": { "amount": "2500", "currency": "USD" }
    }
  }'
```